Teams leaving Claude Opus 4.8 for Claude Fable 5.2 borrow a list written for another model. They complete the Claude Opus 5 migration checklist for Messages API code, substituting `claude-opus-4-8` wherever the model ID being replaced is meant. They also leave behind whatever `effort` value worked best on Claude Opus 4.8, since it was tuned for that model. The value for `claude-fable-5-2` should come from new measurements on the team's own evals, a process called an effort sweep.